Building the best-performing agent in the room is the goal of one Code with Claude session on claude.com. Participants compete directly against one another using a common game harness: they create an agent, send in runs, and follow the results as a leaderboard on the big screen receives streamed scores along with a live feed of the game. This head-to-head build-off is titled "Agent Battle: Mine the Most Diamonds in 45 Minutes."